"What is this thing even called?" asks an engineer at a ski resort, whose app looks up lift and trail policies and should answer guests with references to them. She knows the pattern as RAG, or retrieval-augmented generation: fetch relevant text first, then let the model answer from it. She needs the name to use in Go.

The Claude API content block type for RAG with citations is `search_result`. The Anthropic Go SDK represents it with the struct `anthropic.SearchResultBlockParam`, one of which holds the retrieved policy together with its source and title:

```go
policy := anthropic.SearchResultBlockParam{
    Source:    "https://resort.example.com/lifts",
    Title:     "Lift hours",
    Content:   []anthropic.TextBlockParam{{Text: "The summit lift closes at 3:30 pm."}},
    Citations: anthropic.CitationsConfigParam{Enabled: anthropic.Bool(true)},
}
```

The block belongs in a user message or inside a tool result, and cited text returns on each `TextBlock`'s `Citations`.